# How a business's brand reaches its reports in the Small Business plugin

Anthropic's Small Business plugin produces HTML pages, called artifacts, from its skills. The shared style guide, `small-business/shared/artifact-style.md`, describes how an owner's brand gets onto those pages. The sequence runs as follows.

**1. The website is read.** During setup, the `smb-onboard` skill reads the business's website. The guide tells it to pull the dominant background and accent colors, along with any font-family that the site declares.

**2. The owner is asked.** Nothing is applied yet. The skill shows its findings, in words such as *"Your site uses a deep green and a slab serif — want your reports to match?"*, and it uses them only on a yes.

**3. The values are saved.** The resolved values go into the Brand colors and Logo fields of the `## Business context` block. When a usable font-family turned up, a Brand font line is added. Every skill's artifact then reads these same tokens (CSS custom properties) instead of working them out again.

**4. A page is rendered.** Each artifact opens with an identical header carrying the business name, a one-line statement of the page's job, and the time of generation. If no business name is known yet, the plugin name stands in. A hero or an illustration is not allowed.

```html
<header class="page-header">
  <div class="brand-mark">RM</div>
  <div>
    <h1>Cash Flow Snapshot</h1>
    <p class="meta">Ridgeline Mechanical · Generated Aug 21, 2026</p>
  </div>
</header>
```

**5. The monogram appears.** The `.brand-mark` holds two initials taken from the business name, here RM for Ridgeline Mechanical. It uses `--font-display`, with `--accent` text on an `--accent-soft` background, and keeps one shape across all pages.